Before recommending AI training in a department newsletter, a graduate program coordinator wants an outline so that students can see what ground it covers.

For the Claude Academy course AI Fluency for Scientists (beta), she can list six sections, in this order:

1. Lay the groundwork
2. Give AI the context and goals it needs
3. Build good habits for working with AI
4. Learn to work agentically
5. Find the edge of Claude's evolving capabilities
6. Set benchmarks for the progress that matters to you

The sequence starts with planning how to collaborate and what to share, moves through context, seven habits and handing over whole workflows, and ends with a personal benchmark for judging new models. The course totals 40 lessons for working scientists in the life sciences.